Hana ships her team's checkout logic inside a Claude Code plugin. It works for most colleagues, but Oleg, who always launches with `--worktree` and `--tmux` together, reports that the logic never runs for him.

The cause is ordering. The plugin supplies a WorktreeCreate hook, which runs when Claude Code creates an isolated working copy. When both `--worktree` and `--tmux` are passed, Claude Code creates the worktree before any plugins are loaded, so a hook that lives in a plugin isn't available yet.

The fix is to define the WorktreeCreate hook in a settings file instead of the plugin. From there it runs with both flags.

Hana should also check versions. Before v2.1.300, a plugin's WorktreeCreate hook was skipped even with `--worktree` alone, so a colleague on an older release would see the symptom without `--tmux`.